Before writing any tooling, Fatima wants one terminal command that shows where her startup's Claude telemetry is being exported. She has an API key in an environment variable and calls Anthropic directly, not through a cloud provider.

On the Claude API, the List Telemetry Destinations endpoint gives her that view with a single GET request:

```bash
curl https://api.anthropic.com/v1/organizations/telemetry_destinations \
    -H 'anthropic-version: 2026-10-21' \
    -H "Authorization: Bearer $ANTHROPIC_API_KEY"
```

The key travels as a bearer token in the `Authorization` header. The other header, `anthropic-version`, is set to `2026-10-21` here and is optional for this endpoint. With no query parameters, Fatima receives the first page: up to 20 of the organization's destinations, newest first, plus a `next_page` cursor that is null when nothing remains.